Amara is a freelance developer who builds plugins for clients and keeps them in a public GitHub repository. Her own account belongs to a Claude Platform (Claude Console) organization, and she would like to test from there whether the collection would load into claude.ai.

The endpoint that performs this test is Validate Plugin Marketplace Repository, `POST /v1/organizations/plugin_marketplaces/validate_repository`, but her organization cannot call it. It is part of the Plugins API, and the Plugins API is available to Claude Enterprise organizations only. Claude Platform (Claude Console) organizations are excluded, and so are organizations with HIPAA readiness enabled.

A client on Claude Enterprise, without HIPAA readiness enabled, could run the check instead. The client would use an Admin API key with the `read:plugins` or `write:plugins` scope and pass the address of Amara's public repository as `repository_url`. The check does not connect or store the marketplace.